Planning permissions for Claude Managed Agents on Amazon Bedrock (beta) means planning two sets. One set is for the role whose credentials sign your requests, and the other is for the role under which sessions run. The two sets differ, and AWS's guide lists each. The IAM actions that belong to Claude Managed Agents carry the `bedrock:` prefix.